Yuki builds a design-review app for an architecture firm, where colleagues want to draw on a shared floor plan during a call. Her app has its own interface, so she needs to know whether that changes the route. Drawing on shared content is called annotation in the Zoom Meeting SDK, and the Zoom plugin's singleton-hierarchy guide lists it as a Windows-only feature.

The basic path is `IMeetingService` → `GetAnnotationController()`, which returns an `IAnnotationController`. For annotations in Custom UI, the path continues one step: `IMeetingService` → `GetAnnotationController()` → `GetCustomizedAnnotationController()`. Yuki takes the longer route.

The getter's name has no `Meeting` in it, unlike `GetMeetingShareController()`. In a cross-platform codebase, access to this controller belongs inside `#if defined(WIN32)` guards.